Building TikTok campaigns, ad groups, and video and image ads in Claude, or adjusting budgets, statuses and targeting, is what Markifact says its TikTok Ads MCP handles. Each change is held until the user approves it; the listing's wording is "Every change waits for your approval." Users reach this MCP through the Claude marketplace plugin called TikTok Ads by Markifact.